`save_db` and `load_db` give `ContextualVectorDB`, the Python class in the Claude Cookbook contextual retrieval guide (September 13, 2024), its disk persistence. `save_db` pickles three items: the embeddings, the chunk metadata and the query cache, which it first serializes to JSON. `load_db` restores them, and it raises `ValueError` when the file is missing; `load_data` then has to build a new database.

```python
def save_db(self):
    data = {
        "embeddings": self.embeddings,
        "metadata": self.metadata,
        "query_cache": json.dumps(self.query_cache),
    }
    os.makedirs(os.path.dirname(self.db_path), exist_ok=True)
    with open(self.db_path, "wb") as file:
        pickle.dump(data, file)
```